Claude Sonnet 5.6 and Claude Sonnet 5.5 are both compatible with Zero Data Retention, abbreviated ZDR. Each model runs automated safety classifiers on every request, and those checks can block a request or cause it to fall back to another Sonnet model. Anthropic lists the two models as ZDR-compatible with those safeguards in place.